To get an LCOV report, a coverage report in the LCOV format, a Dart developer working with Claude can turn to a skill made for that job. It uses the coverage package to collect coverage and also creates the report. This skill comes with the Dart and Flutter plugin for Claude, where it is named `dart-collect-coverage`.